**Avoiding casual formatting in legal output**

A discovery analysis that comes back looking informal may simply reflect a prompt that never asked for anything else, since casual formatting can be the default when no direction is given. Formal tone, proper headings and a suitable citation style follow from naming the kind of document wanted. With Claude, requesting a "professional legal memo with clear sections" supplies that signal.